More ways to group and filter usage and cost data are available on Claude Platform than the legacy Usage and Cost API provides. An engineer whose reporting job has outgrown the dimensions of the legacy endpoints can migrate it, and anyone writing a first integration should skip the legacy API altogether. In both cases the destination is the Usage and Cost Analytics API, which has beta status.